# Ending lasting approvals for tools that aren't read-only

An administrator may want Claude Desktop on 3P to stop honoring users' lasting approvals only for plugin server tools that the MCP server hasn't marked read-only. With the right setting, such tools lose the **Allow for all tasks** option on the prompt, and their saved approvals go unused, although scheduled runs still rely on them. That setting is `mcpWriteToolsAlwaysAllowEnabled`, with the value `false`.